Omar, a platform engineer, needs his terminal back for other work, but the job he started through Claude Code on a remote build service isn't finished. He wonders whether sending the session to the background will take the job along.

His job is an MCP task, long work that a Model Context Protocol (MCP) server runs itself. On Claude Code v2.1.330 or later, backgrounding the session moves the task to the background session when all of these hold:

- He hasn't made Claude wait for the result.
- The task was started in the current main conversation.
- Its server is remote and has neither `headers` nor `headersHelper` configured.

If the task moved, Omar collects the output by attaching to the background session and asking Claude for the result.